**`status` and `requirement_cited`**

`status` is a required enum in the quality register record of Anthropic's claude-for-manufacturing plugin, with four values. `blocked` means no requirement could be located. `awaiting_approval` means the NCR (nonconformance report) is not yet `approved`. The other two are `open` and `closed`. A related field, `requirement_cited`, gives the document and locator in one line; it is null, with `status: blocked`, when the requirement is not locatable. A populated example:

```yaml
requirement_cited: "4471-B-drawing.pdf, p2, datum B, true position 0.002 in max"
status: open
```